**Our app is built on Microsoft's AI abstractions for .NET. Do I have to write my own adapter to plug Claude in?**

You don't. The Anthropic C# SDK (the `Anthropic` NuGet package) ships an implementation of the `IChatClient` interface from the `Microsoft.Extensions.AI.Abstractions` library. Because of that, an `AnthropicClient` can be used with other libraries that integrate with those core abstractions. The same applies to `Anthropic.Services.IBetaService`.

One practical example is the MCP C# SDK, the `ModelContextProtocol` library: its tools can be used directly with an `AnthropicClient` exposed through `IChatClient`. You get the interface from a client by calling `AsIChatClient` with a model ID, as in `client.AsIChatClient("claude-opus-5-6")`.